**Plugins for a Claude Code image that never goes online**

Some Claude Code deployments run fully offline, so the plugins directory has to be filled in ahead of time, when the image is built. `CLAUDE_CODE_PLUGIN_KEEP_MARKETPLACE_ON_FAILURE` isn't the right tool there, since Claude Code still attempts the clone for any plugin marketplace (plugin catalog) that was never cloned. The variable to use for pre-populating the directory during the image build is `CLAUDE_CODE_PLUGIN_SEED_DIR`.